The inlining threshold of about 2 MB governs how the full report of the `/claude-api hillclimb` workflow stores attachments, the input and output files linked to eval cases of a Claude app. A file under that size is embedded in `report.html` itself. A larger file is left as a download link, which stops the report from ballooning. The figure is approximate, and it concerns the full viewer only, because the lite report renders no artifacts.